**New admin here. I see I can remove a channel from Claude Tag, reset it, or turn Claude off. Which do I pick?**

Match the action to your goal:

- **Remove the channel** when you're retiring a Slack channel that used Claude, or when you no longer need its sessions or memory (what Claude keeps about the channel between sessions).
- **Turn Claude off** by changing the channel's settings when you want Claude to stay out of that channel. Removal is the wrong tool for this.
- **Do a channel reset** when you want the settings cleared while the sessions and memory survive.

For example, a finished project's channel whose Claude history nobody needs is a removal case. Removal through the Claude Tag API is in beta and open only to Claude Enterprise organizations.